**My call to list Managed Agents deployments only returns 20 items. Can I set the page size to 500 and get them all at once?**

No, 500 is above the cap. The `limit` query parameter on the Claude API's `GET /v1/deployments` endpoint (Managed Agents beta) sets the most results a single page can hold. Its default is 20, which explains what you are seeing, and the highest allowed value is 100:

```bash
curl "https://api.anthropic.com/v1/deployments?limit=100" \
    -H 'anthropic-version: 2026-10-21' \
    -H 'anthropic-beta: managed-agents-2026-04-01' \
    -H "Authorization: Bearer $ANTHROPIC_API_KEY"
```

If you have more than 100 deployments, fetch further pages by passing the response's `next_page` cursor in the `page` parameter.